**Questions operators ask about restoring a self-hosted Claude Managed Agents database**

*Can any organization run this deployment?*
No. Access to self-hosted Claude Managed Agents is granted on request, and the request goes to your Anthropic account team.

*What does a restore do?*
It puts a backup in place of the deployment's database and starts the release that produced that backup.

*Is it tied to rollbacks?*
A rollback is the case that requires it: you go back from an upgrade, and the old release refuses the database that the upgrade migrated. You can also restore while staying on one release. The steps still speak of an "old" release and a "new" release, and both words then refer to the release that you run.

*How much data is lost?*
Everything that clients wrote from the moment the backup started is discarded.

*Do sessions keep their files?*
Sessions created since the backup lose the files in `/workspace` unless you copy those files. Files API outputs written after the backup are also lost. Download the outputs that you need while the new release is still running.

*What happens to a turn that hadn't finished?*
It runs again, so the tool calls in that turn can happen a second time.

*An agent was paused yesterday, and the backup is three days old. Does it stay paused?*
Not by default. A restore lifts agent pauses that came after the backup, and that includes pauses from risk detection. Follow the "Keep a pause through a database restore" procedure, which leads back to the ordinary restore steps. Skip it only when you're sure that, since the backup, no agent was paused and no sandbox was force-stopped.